Two situations call for a unit-test-writing agent in one of the worked examples for Claude Code plugin authors: the assistant has just written new functions and tests should be generated proactively, or the user explicitly asks for tests on a specific module. Both appear in the agent's `whenToUse` text, its prose description of when to invoke it. The example comes from the AI-Assisted Agent Generation Template in plugin-dev's agent-development skill, in the anthropics/claude-plugins-official repository. There the agent carries the identifier `test-generator`, and its file is `agents/test-generator.md`.